**I started an mcpdo load test, then ran `tools/list` in another terminal on the same connection and it just hangs. Is something broken?**

Nothing is broken; the command is queued. In the MCP Inspector's mcpdo, each connection handles one call at a time, and a whole `tools/call --load` run counts as a single call. Your `tools/list` will begin as soon as the load run finishes.

The wait applies only to new commands on that particular connection. Other connections keep working normally, and a `logging/tail` or `resources/subscribe` stream that was already running before the load test is not affected.